**Q: I run engineering at a small company, and "everyone ships" sounds like roles disappear and marketing starts approving pull requests. That's what the Claude Code startup guide found, right?**

No. "The Claude Code guide for startups" (August 20, 2026) found that a division of labor still existed at the companies interviewed: marketers still focused on marketing and developers on developing. What was open to everyone was the first step, taking an idea to a working prototype, which the guide calls going from 0 to 1. The guide also found that the most effective startups built mechanisms to make these contributions systemic rather than leaving them to chance or individual ambition. It describes three such mechanisms: creating connections, standup showcases and sharing skills.